# How-to: configure keys for a Kubernetes issuer in Workload Identity Federation

Workload Identity Federation lets pods exchange a cluster-issued JWT for a Claude API token. Anthropic checks the signature against the issuer's public keys (the JWKS), obtained according to the `jwks` field that you set when registering the issuer. That field's `type` is one of `discovery` (the default), `explicit_url` or `inline`, and the companion fields of one type are mutually exclusive with those of another.

**For a managed cluster such as EKS or GKE:**

1. Use `discovery`, which suits providers with a public OIDC discovery document. Anthropic fetches `<discovery_base or issuer_url>/.well-known/openid-configuration` and follows `jwks_uri` to the keys.
2. Set `discovery_base` if the discovery URL differs from `issuer_url`: `{ "type": "discovery", "discovery_base": "https://..." }`.
3. Test it by fetching the discovery document over public HTTPS on port 443 and confirming that `jwks_uri` resolves.

An issuer whose TLS certificate comes from a private CA can add the optional `ca_cert_pem` string, accepted by `discovery` and `explicit_url`. To test an `explicit_url` issuer, fetch its JWKS URL directly.

**For a self-managed cluster with a cluster-internal issuer URL:**

1. Use `inline`, where Anthropic makes no outbound request and reads `issuer_url` only to compare it with the token's `iss` claim. Air-gapped environments and teams wanting explicit control over rotation use the same mode.
2. Copy the array of JWK objects under `keys` in the JWKS document, not the wrapper object, into `{ "type": "inline", "keys": [...] }`.
3. Add an issuer update to your rotation procedure. Inline keys never refresh automatically, and all exchanges fail signature verification after a rotation until you supply the new JWKS.
4. When exchanges fail, confirm that the signing key is still one that you registered.